A 400 error from Claude 4.7 or a later model, on a Messages API request that contains `"type": "enabled"` and `budget_tokens` inside `thinking`, has a known cause. Those models reject fixed thinking budgets outright. The setting in question is called extended thinking, a deprecated legacy feature of Claude Platform. Developers who hit this error should switch the request to adaptive thinking, the recommended alternative.